A tax preparer's export has finished, and he expects Claude to drop a long web address into the chat. He also plans to download the file at the end of the week.

The tres-report-create skill in the TRES Finance plugin for Claude Code tells Claude never to paste the raw presigned URL, because it is long, ugly and full of credentials. Claude presents a clickable markdown link with the full URL hidden in the link target:

```markdown
[Click here to download your report](<the full presigned link>)
```

The anchor text stays short and human, and it may be tailored to the report, as in `[Download your ERP Pre-Sync report (CSV)](<link>)`. Claude also mentions that the link is presigned and expires after a limited window of about 24 hours, so waiting several days would outlast it.